A former clinic administrator sees a problem in her field that software could address, but she has no technical background. She wants to know whether someone like her has built a paying business this way, and how long it took.

Anthropic's case study on Lovable, a product that turns plain-language descriptions into software, gives one example. Alan, a non-technical founder, set out to fix healthcare staffing. He built an AI-powered staffing platform on Lovable in five months, and according to the case study it was generating a million dollars in revenue.

The case study presents Alan to illustrate its point that the people closest to a problem can now create the software to solve it. The five months and the million dollars describe his platform alone, so the administrator should read them as one founder's result.